**Off, should be On, yet rated passed?**

*Is this a bug? A Security posture control from the Compliance API looks like this:*

```json
"id": "directory_sync_enabled",
"status": "failed_check_accepted_risk",
"rating": "passed",
"current_value": "Off",
"desired_state": "On"
```

That's expected. `rating` is the control's result and `status` is the reason for it. Here the automatic check fails, but an accepted risk is in effect, which rates as `passed`. In the example response, this control carries an attestation whose `state` is `in_force`. Compare `sso_enabled` in the same example, which is "On" against a desired "On" and has `passed` in both fields. By `rating` alone the two are indistinguishable, so code that needs to separate an accepted risk from a check that really passes must read `status`.